# AthenaHQ: Measuring Brand Visibility in AI Answers from Claude

AthenaHQ is a platform for Generative Engine Optimization (GEO) and Answer Engine Optimization (AEO). Its purpose is to measure how brands appear across AI answer engines and to improve that appearance. The company's plugin is listed in the Claude marketplace, where it is described as a way to analyze and improve a brand's AI visibility with metrics, sources, competitor benchmarks and content workflows. Authorized users can both study their visibility and run their AthenaHQ workspace without leaving Claude.

Three of the plugin's capability groups follow the path from measurement to published material.

**Analytics** is the measuring side. It covers share of voice, mention rate, citation rate and average position, along with trends, prompts, sources, attributes and benchmarks against competitors.

**Workspace management** concerns the objects that make up an AthenaHQ workspace. From Claude, a user can create and manage prompts, topics, locations, tags, saved views, brand facts, content pillars and tracked URLs.

**Content workflows** concern written material in three forms: briefs, drafts and content. The plugin supports seven actions on them, which are create, revise, approve, publish, move, restore and delete.

Prompts show up in two of these groups. Under analytics they are something a user examines, and under workspace management they are something a user creates and manages. The plugin therefore does more than report on a brand, since it also lets a user change what is in the workspace and take a piece of content as far as publication.